Someone building a stargazing planner asks a forum how to make Claude reason about moon phases and viewing times. The top reply says to reserve a set number of tokens for reasoning on every request. Before copying it, the developer wonders whether the advice is current.

It describes extended thinking, the mode that gives Claude a fixed token budget for its reasoning. Extended thinking is deprecated and belongs to earlier models, so a new project shouldn't be built on it.

Adaptive thinking is the approach to use with Claude Opus 5.6 on the Messages API. Claude thinks little or not at all about a one-fact question and at length about a tricky one. In Python:

```python
response = client.messages.create(
    model="claude-opus-5-6",
    max_tokens=16000,
    thinking={"type": "adaptive"},
    messages=[{"role": "user", "content": prompt}],
)
```

To adjust the amount, the developer changes effort, which controls how readily and how deeply Claude thinks.